An agent that audits a retailer's product listings works through hundreds of items in one conversation. The developer wants it to know how much room is left, so that it can wrap up in time instead of guessing.

That ability is called context awareness: the model tracks its remaining context window throughout a conversation and manages a long-running task against the space that remains. Only two models have it, Claude Sonnet 4.5 and Claude Haiku 4.5. Claude Sonnet 4.5 is retired on Anthropic-operated platforms, while partner-operated platforms set their own retirement schedules, so on the former Claude Haiku 4.5 is the model to look at. The feature is automatic on the Claude API. If the audit agent runs on any other model, the way to give it an explicit budget is task budgets, which are in beta and need a model that supports them.